**My JSON schema travels in the same Claude API request as the prompt. Doesn't it get identical HIPAA protection?**

Not when you use structured outputs or tools with `strict: true`. In those cases the Claude API compiles your JSON schema into a grammar and caches it apart from message content. The protections for protected health information (PHI) that apply to prompts and Claude's responses do not apply equally to these cached schemas. Sending everything in one request therefore doesn't give every part the same treatment. For that reason, schema definitions must stay free of PHI, and patient-specific details belong only in message content.